Returned Windows devices that once had a Claude Desktop .exe install, since removed, needed another cleanup after 2026-12-29. With v20.10192.0, the cleanup script for third-party (3P) deployments began deleting the third-party data left on such devices, along with data set aside by Claude Setup. Administrators had to obtain the new `Remove-ClaudeUserData.ps1` and rerun it on those machines.